**Q: If I ask the corporate-legal plugin for upcoming entity filings without giving a time range, it looks three months out, correct?**

Yes, the default window is the next 90 days. The report mode of the entity-compliance skill in anthropics/claude-for-legal surfaces upcoming filing deadlines and also flags items that are already overdue. You run it with this command, where the optional `--days` flag changes the look-ahead window:

```
/corporate-legal:entity-compliance --report [--days 30|60|90|180]
```

The listed choices are 30, 60, 90 or 180 days. Leaving the flag off gives 90. The deadlines are reference only, and the skill says to confirm them with your registered agent or the Secretary of State.